Failed turns in Auto mode are a risk for older installs of Claude Desktop on 3P with Amazon Bedrock once Claude Code's built-in safety check ends on February 16, 2027. Preventing them takes updates ahead of that date, in a set order. Any SSH hosts where the administrator installs Claude Code personally come first. Every device then needs Claude Desktop 19.9903.1 or later.